A 401 or 403 from the Zoom Phone API can appear even when OAuth itself succeeds. Three questions apply in that situation: are the correct app type and account context being used, is the access token current with a functioning refresh flow, and does the app have the required scopes and was it re-authorized? These questions come from "Zoom Phone Common Issues", the troubleshooting guide included in the Zoom Plugin for Claude, a partner-built plugin in the anthropics/knowledge-work-plugins repository.